**Claude user profiles: new one per request, per session, or what? And does the ID leak customer data?**

**Answer:** Create one per end customer, once. An end customer is a person or company that uses Claude through your product, and the user profile lets Anthropic tell their requests apart from everyone else's. After you create the profile on Claude Platform, keep its ID and send that same ID on every request you make for that customer.

Anthropic assigns the ID, which starts with `uprof_`. It is opaque: none of the details you supplied, such as a name or metadata, are held in it. So a customer who makes many requests over many sessions still has one profile and one `uprof_` ID, reused each time.